The owner of a small translation agency is about to let a glossary tool built on the Claude API charge its usage to the agency's Anthropic account. Before approving, he wonders what the tool's maker will learn about him and his business.

The linked billing terms address this. Linked billing, announced in beta on November 17, 2026, lets a product bill a customer's usage to that customer's Claude Platform organization. Under its terms, Anthropic may share the customer's name, email, organization name, and similar information with the product that the customer links to.

For the agency owner, approving the link means that the glossary tool may receive his name, his email, the name of the agency's organization, and information of a similar kind. The list is open-ended, since the terms include "similar information" alongside the three named items.